**Case study: a museum's exhibit guide on Claude Sonnet 5.6, from opening to the next morning**

A museum runs a question-answering kiosk on the Claude API with Claude Sonnet 5.6. Every request begins with the same long exhibit catalog, marked for prompt caching so that later requests read the stored prefix instead of paying full input price:

```json
"system": [
  {"type": "text", "text": "<exhibit catalog>", "cache_control": {"type": "ephemeral"}}
]
```

**Opening hours.** Visitors ask something every minute or two. The marker above uses the default TTL, a lifetime of 5 minutes, and the entry never expires while this pace holds. Each read sets the timer back to its full length without any extra fee, a rule that applies to 1-hour entries as well.

**A proposed change.** One developer suggests `"ttl": "1h"` for safety. With continuous traffic it would prevent no misses, because each request already renews the entry. Its only effect would be the write price, 2× base input compared with 1.25× for the 5-minute TTL. The team keeps the default, which is strictly cheaper for this pattern.

**A school group arrives.** Requests bunch together, and the warm entry helps with volume. Cache reads on the Claude API do not count toward input-token rate limits on most models, so a live entry can lift effective throughput in addition to saving money. A kiosk built on Haiku 3.5, the documented exception, could not rely on that.

**Closing time.** The overnight gap lasts far more than an hour, which is beyond what either TTL addresses directly. Two choices remain: re-warm the cache on a schedule, known as pre-warming, or accept that the first visitor's request is a cold miss. The museum accepts the miss.